Fewer prompts appeared in attended Cowork tasks from 2026-12-04: on a private site added to Allowed sites in Settings, Claude stopped asking at every step. This applied to third-party deployments of Claude Desktop v18.35363.2 with `builtinBrowserEnabled` on. Administrators who wanted the prompts to stay could keep them, at the cost of ending saved approvals in both Chat and Cowork, by setting `mcpPersistentAlwaysAllowEnabled` to `false`.